A DevOps engineer is scripting a health check after a fresh install and needs a command whose exit code tells her whether sandboxes can be created.

In NVIDIA OpenShell, the gateway is the local service that creates sandboxes. The OpenShell quickstart for Claude Managed Agents checks it like this:

```sh
openshell --version      # openshell 0.1.2
openshell sandbox list   # "No sandboxes found." and exit 0
```

On a healthy fresh install, `openshell sandbox list` prints "No sandboxes found." and exits 0. The more obvious candidate, `openshell status`, is unsuitable, because it exits 0 even with no gateway configured, and her script would report success on a broken host. If the list command fails, the debugging table in `../CLAUDE.md` has rows for no gateway registered and for a host that is itself a Kubernetes pod.